**Q: Does the ic-memo skill say anything about numbers matching across the memo's tables?**

It does. One of the notes in the ic-memo skill, part of the valuation-reviewer agent plugin in Anthropic's anthropics/financial-services repository, says the financial tables in an investment committee memo should tie, meaning they agree with one another. Claude is told to check three things: that EBITDA (earnings before interest, taxes, depreciation and amortization) bridges, that S&U (sources & uses) balances, and that the returns math is consistent. The repository's README still makes users responsible for verifying outputs, which it describes as drafts for review by a qualified professional.